`install_apps.py` is the script in the m5-onboard skill (cwc-makers plugin) that installs or refreshes apps on an M5Stack device that has already been flashed, with no re-flashing:

```
python3 scripts/install_apps.py --port <PORT> --src buddy
```

`<PORT>` stands for whatever the port-detection script `detect.py` printed on the last full run, such as `/dev/cu.usbmodem1101`, `/dev/ttyACM0` or `COM3`. Besides the name `buddy`, the `--src` option accepts any path to a directory of `.py` files.